By default, the `left_click_drag` and `left_mouse_down` actions in the Claude beta Messages API's browser toolset operate on the active tab. Directing either one at a particular tab means naming that tab in the action's input. The field for this is optional, accepts a string or null, and is called `tab_id`. The `left_click_drag` input below uses a placeholder for the tab's identifier:

```json
{
  "from": { "type": "coordinate", "x": 10, "y": 90 },
  "target": { "type": "coordinate", "x": 400, "y": 90 },
  "tab_id": "<tab_id>"
}
```